A QA tester at a file storage company flags a pop-up that appears before files are removed. It asks "Are you sure?" and offers "OK" and "Cancel", and she thinks that a hurried user would not know what either button does.

The ux-copy skill in Anthropic's Design plugin has three rules for confirmation dialogs, the prompts that ask a user to approve an action. Make the action clear: "Delete 3 files?" rather than "Are you sure?". Describe the consequences: "This can't be undone". Label the buttons with the action: "Delete files" / "Keep files" rather than "OK" / "Cancel".

Put together, her rewritten dialog asks "Delete 3 files?", adds "This can't be undone" where that is true, and offers the buttons "Delete files" and "Keep files". She can attach that wording to her bug report.